Does a workspace id reach the Claude API automatically from a C# client that uses an API key? In the Anthropic C# SDK, getting the id into a request header takes explicit code: an `anthropic-workspace-id` entry in `ExtraHeaders`, either at construction or on a copy made by `WithOptions`. Relying on `ANTHROPIC_WORKSPACE_ID` does not work in this case, because the SDK sends no header for it under API key authentication.

```csharp
var scoped = client.WithOptions(options => options with
{
    ExtraHeaders = new Dictionary<string, string> { ["anthropic-workspace-id"] = "wrkspc_..." },
});
```